**Q: When I first turned on voice in Claude Code, the bottom of the screen said "hold space to speak". Now it's gone. Did dictation break?**

The hint's disappearance alone doesn't indicate a problem. Claude Code shows `hold space to speak` in the input footer only during the first three sessions with voice dictation enabled, and only while the prompt is empty. It is also hidden whenever you have a custom status line configured.

The hint follows your current `voice:pushToTalk` binding, so rebinding the dictation key updates it. Its wording is identical in hold mode and tap mode, which means it can't tell you which of the two is active.